`max_tokens` on the advisor tool definition (Claude Messages API, beta header `advisor-tool-2026-03-01`) is an optional integer that caps the total output of the advisor model, the model that the executor consults, for each call. Thinking and text both count toward it. The minimum value is 1024, and the default is the advisor model's output cap.

```json
{"type": "advisor_20260301", "name": "advisor", "model": "claude-opus-5-6", "max_tokens": 2048}
```